**Guarding against the occasional very expensive agent run**

Most runs of an agent may be affordable while a small number are very costly. On Claude Platform that pattern calls for two settings used together. One is a Claude Managed Agents session budget, whose amount is expressed in cents (a value of "500" equals $5). The other is a workspace spend limit, which backs up every other cost control in use.